Review costs can be exported per repository, grouped by day, week or month, from the admin settings of Code Review. The export's coverage is a choice among a single repository, a single GitHub organization, or all. Anthropic listed this capability in the changelog for Claude Code 2.1.323, where the control that produces the file is named the Download CSV button.